**Checking ZDR eligibility for shell command execution**

A developer checking which Claude API features qualify for ZDR, short for zero data retention, will find shell command execution among the eligible ones, with the caveat that Covered Models are subject to restrictions. The commands are run client-side, in the developer's own environment, by an application that receives them from Claude in `tool_use` blocks and returns the output in `tool_result` blocks. The feature holding this ZDR-eligible status is the bash tool, whose current version is `bash_20250124`.